# A gateway certificate that is unfit for its role

Suppose the TLS chain of your LLM gateway includes an intermediate or root certificate that was never marked as a certificate authority. Or suppose a certificate in that chain has an extended key usage that omits server authentication. In either case the chain holds a certificate that is invalid for the job it does, and Claude Desktop on third-party (3P) reports the problem as `Unable to connect to API (INVALID_PURPOSE)`.